**Registry SSH values that seem to be ignored**

An administrator may write SSH client values to the Windows registry and find that Claude Desktop doesn't follow them. This happens when the device also gets configuration from the Enterprise Admin Console or from a bootstrap server whose response is available. That configuration overrides the registry for both SSH keys, and omitting the keys from it doesn't let the registry values through. The remedy is to define `sshTransport` and `sshClientPath` on the server or in the console.